**Decision guide: which Fulfil connector capability fits the task**

The Fulfil connector links Claude to Fulfil, an ERP (enterprise resource planning system) for growing e-commerce brands. Its marketplace listing describes several ways of working, and the task determines which one applies.

**If a built-in report already covers the question,** ask Claude to run it. Any built-in Fulfil report is available to Claude, which can also page through long results. A sample request from the listing is "Run the inventory valuation report as of month end and summarize the biggest movers."

**If the standard reports don't answer the question,** the next option is the data warehouse. Claude can query it with SQL, and those queries are read-only. Gross margin by channel over the last four quarters is the listing's example of this kind of analysis.

**If the goal is to connect other software to Fulfil,** rely on the integration material. The connector supplies model schemas along with documentation for the REST and JSON-RPC APIs. With these, Claude can help write and debug integrations against the merchant's own instance.

**If something in Fulfil has to change,** Claude can make the change. Confirming a sale, creating a record, updating a record and moving a document through its workflow are the actions that the listing names. Such writes are subject to the same permissions and workflow rules that apply in the Fulfil app.